# Five mistaken assumptions about operating the Anthropic Terraform provider

These assumptions concern the `anthropics/anthropic` provider, which manages Claude Platform resources. "State" below means Terraform's record of the objects it manages.

**"A create that hit a server error gets retried for me."** For most creates it doesn't. Following a server error or a dropped connection, the provider holds back from a second attempt so that it won't make duplicates.

**"An object missing from state was never created."** It may exist anyway. A server error, a dropped connection or an interrupted apply can each leave a real object that state doesn't list. Look for it, and import it if you find it, using the import ID format on the resource's Terraform Registry reference page. Skipping the import means that the next apply can either fail or create a second copy.

**"A write-only argument keeps my secret out of saved plans."** The variable that supplies it matters too. A saved plan captures the values of all non-ephemeral variables, so a variable feeding an argument whose name ends in `_wo` needs `ephemeral = true`:

```hcl
variable "repo_secret" {
  type      = string
  ephemeral = true
}
```

**"One scheduled plan command is the whole drift check."** Drift, meaning changes made outside Terraform, calls for two scheduled commands: `terraform plan`, and `terraform plan -refresh-only` at the same cadence.

**"The refresh-only plan will always reveal a federation rule enabled in another workspace."** It shows that change on one condition: nobody has run `terraform apply` since the rule was enabled there. Once an apply has run, the command no longer surfaces it.